**A Claude Security token with no revocation on record**

A personal access token for the Claude Security API may have been revoked even when Anthropic's Compliance API activity feed shows no sign of it, because certain revocations, including ones made outside Claude Security, go unrecorded. When a user's revocation of their token is captured, the activity type is `claude_security_access_token_revoked`. The start of the token's life, a user creating it, is filed under `claude_security_access_token_created`.